`IZoomSDKRenderer` handles raw video in the Zoom Meeting SDK for Linux. The Linux reference in the partner-built Zoom plugin (`anthropics/knowledge-work-plugins`) lists five methods for setting and reading the resolution and for managing a video subscription:

```
setRawDataResolution(ZoomSDKResolution)         -> SDKError
subscribe(uint32_t userId, ZoomSDKRawDataType)  -> SDKError
unSubscribe()                                   -> SDKError
getResolution()                                 -> ZoomSDKResolution
getSubscribeId()                                -> uint32_t  // user ID
```

The `ZoomSDKResolution` values are `ZoomSDKResolution_90P`, `_180P`, `_360P`, `_720P` and `_1080P`.